**`allowed_tools` in the Python Agent SDK**

`allowed_tools` is a `list[str]` option of `ClaudeAgentOptions` in the Claude Agent SDK for Python, empty (`[]`) by default. It names tools whose calls are auto-approved, apart from the calls that still need approval. The list is not a restriction: Claude can still call the session's other tools, and blocking one takes `disallowed_tools`. Naming one of the task-tracking tools in `allowed_tools` has a second effect, because Claude Code then also opts the session in to them.

```python
from claude_agent_sdk import ClaudeAgentOptions

options = ClaudeAgentOptions(allowed_tools=["Write", "Edit"])
```